**Removing `speed` from the SDK's retry after a refusal**

When the Claude SDK retries a refused `speed: "fast"` request on another model, the way to reach standard speed is to strip `speed` from the retried request. The entry value that does so is `null`, and it goes on every entry given to the refusal fallback middleware. Developers who know server-side fallback, where the API performs the retry, may reach for `"standard"`, but that is the wrong value for this client-side middleware. A TypeScript entry looks like this:

```typescript
{ model, speed: null }
```